**Any way to test the BillingMart MCP server without touching real customers?**

Yes. BillingMart's MCP server, the plugin that connects Claude to a BillingMart workspace, supports sandbox workspaces. Its Claude marketplace listing describes these as being for testing without affecting live customers, so you can try requests such as drafting an invoice or looking up a client away from the people you actually bill. The listing also states how the server reaches your data: it uses BillingMart's first-party API, meaning the interface provided by BillingMart itself.